**Money Forward and the Origins of MEPAR**

Money Forward is one of Japan's largest cloud-based financial software companies. Founded in 2012, it offers products for personal finance, accounting, payroll and invoicing, and it serves more than 17 million individual users and 400,000 businesses. Anthropic's Claude Code case study describes the company as evolving from digital transformation to AI transformation, with the goal of becoming Japan's leading back-office AI company.

The company's engineers were not new to AI coding tools, but they had run into limits that went deeper than compatibility with an integrated development environment (IDE). According to the case study, the existing tools hit a wall when code had to be migrated, because each understood only a single project within one IDE. Claude Code, by contrast, understood and navigated the full context across languages and repositories.

Money Forward launched an initiative called MEPAR, short for Money Forward Engineering Productivity AI Research. Its mission was to ensure that every engineer gets a productivity boost. MEPAR tried AI tools with small groups of engineers, opened a public channel for each trial so members could exchange thoughts and share how they used the tool, and rolled out only the tools that received strong feedback.

Tran Ba Vinh Son, Group Company CTO and Manager of MEPAR, tied this work to competition. "Speed is our core value and moat," Son said. "Developer productivity is therefore a business strategy: the faster we turn ideas into reliable products, the stronger our competitive position." The vision Son described is an AI-assisted development model in which Claude is an integral teammate across planning, implementation, testing and operations.